**We use `apiKeyHelper` in Claude Code with a shell one-liner that fetches a token. Can I paste that line into the admin console?**

No. The Enterprise Admin Console's replacement for `apiKeyHelper` is the **Helper script** field on the **Connection** page, and it takes the path to a program, not a shell command. Your one-liner has to become a program that the field can point to. Naming the path in the console doesn't put the program on anyone's machine, so you still need to install it on each developer's computer. Move this setting into the console before you remove the managed settings from computers, which happens after you turn on sign-in from Claude Code.